To check the CloudFormation output of its AWS CDK code, the archived Long-Horizon Coding Agent Demo (anthropics/riv2025-long-horizon-coding-agent-demo) relies on tests that the coding agent generates. Each of these runs `cdk synth` and examines the CloudFormation that comes out. Jest is the test framework, and the directory holding these CDK infrastructure tests is `infrastructure/test/`.